Two kinds of credential are kept apart in the ops container of Anthropic's openshell-policy quickstart, where tools run next to the Dockerized NVIDIA OpenShell gateway. The dispatcher, which polls the work queue, uses only the environment key and must never be given the personal profile. Commands like `make reviewer` and `make demo` call the API as the user, so they need the `ant auth login` profile inside the container. The switch that mounts it read-only is `OPS_ANT_PROFILE=1`.

```sh
scripts/ops make dispatcher                 # no profile
OPS_ANT_PROFILE=1 scripts/ops make demo
```